When the OpenTelemetry Collector that receives Claude Desktop on third-party (3P) logs runs in a container, its log folder belongs on a volume that survives longer than the container does. Two permission rules apply with or without a container: the collector's account can write there, and opening the folder is limited to that account plus the analysts who work with the files. The folder has to exist before the collector restarts with the file exporter, and its path is `/var/log/claude-otlp`.